A general counsel at a publishing house has three governance meetings this month, while her deputy has never linked his calendar to anything. Both want a draft for the right meeting.

The board-minutes skill in Anthropic's corporate-legal plugin covers both cases. When a search through the authorized calendar connector finds board or committee meetings, the skill has Claude present them as a numbered list, each with meeting name, date, time, and location or virtual status. Claude then asks: "Which one are these minutes for? Or is it a different meeting not on here?" The general counsel picks one or names another.

For the deputy, the fallback applies. If the calendar connector is not authorized or returns nothing, Claude is told to ask directly which meeting it is, on what date, and of what type: full board, or which committee.